**Q: Where do I switch on the claude.ai import wizard for Claude Desktop on a third-party provider?**

It depends on how you deliver settings to Claude Desktop on 3P, Anthropic's name for that setup. In the Enterprise Admin Console, go to Capabilities > Claude.ai data import and turn on Enable import. With MDM or a bootstrap server, set `enabled` to `true` under `claudeAiImport`.

Users then open the wizard by going to Settings > Import & export and clicking "Import…". The wizard is off by default. Importing history from a Claude Enterprise organization also requires an Owner or Primary Owner to turn on "Allow members to export their own data" in claude.ai.